**Tidying up by hand, then running a plan**

Two leftovers bothered a developer at a car-wash booking startup: an old environment and an unused service account. They removed both outside Terraform, archiving one and deleting the other, but left the resource blocks in place.

When an object is deleted or archived outside Terraform, the Anthropic Terraform provider's next plan warns that it is gone and proposes to create it again. That is the outcome for the `anthropic_beta_environment`, and applying the plan brings back a new one.

The `anthropic_service_account` depends on the credential. For service accounts, workspace service accounts and federation resources, a federation profile or login that lacks the `org:admin` OAuth scope gets an error in place of the warning. The startup's pipeline uses such a profile, so its plan stops there. With a federation profile or login, seeing the warning for these resources takes one that has `org:admin`.